**Group-by values and the report total**

Group-by values are what separate a Usage and Cost Analytics API report by project or project tag from its total: leave them out of the same request and the response gives the total. If the sum of the grouped rows differs from it only in the last few decimal places, the cause is rounding. Reports by project and project tag are a beta feature with the header `analytics-usage-cost-2026-08-24`.